**Q: I lost track of a header value that we registered on an Anthropic telemetry destination. I figure I can read it back through the `anthropic_telemetry_destinations` data source in Terraform. Will that work?**

It won't. Header values on a telemetry destination are write-only and are never returned. The Anthropic Terraform provider's data source exposes `header_names`, a read-only List of String that holds only the names of the destination's registered request headers. You can use it to confirm which headers are registered, but not what they contain. This output lists the names for each destination:

```hcl
data "anthropic_telemetry_destinations" "all" {}

output "header_names" {
  value = data.anthropic_telemetry_destinations.all.items[*].header_names
}
```